**Minimum SDK version to pin for org management?**

*Our platform team writes services in more than one language and pins dependencies hard. We want member and workspace management through Anthropic's SDKs, plus something for shell scripts.*

Pin each SDK to a release from August 26, 2026 or later. From that date on, every Anthropic SDK exposes the Admin API, the organization management endpoints under `/v1/organizations/*`, as `client.beta.organization`. Your shell scripts can use the `ant` CLI, where the same API sits under `ant beta:organization`. Note the `beta` namespace in both names. One gap remains regardless of version: the legacy reports `GET /v1/organizations/usage_report/messages` and `GET /v1/organizations/cost_report` are not in the SDKs and need raw HTTP.